**Managed Devices and Malware Protection (Specialized Access)**

Managed Devices and Malware Protection is the device requirement for Specialized Access in Anthropic's Cyber Verification Program. Approved Users must reach the Granted Workspace (the workspace the grant covers) only from devices the customer controls and manages, not personal ones, with automatic or regularly scheduled operating-system updates. Each device must run application allow-listing or deny-listing in enforce mode, or an endpoint detection and response agent in block or prevent mode. A managed virtual desktop or enclave meeting this standard qualifies. Government entities can satisfy it with a FISMA Authority to Operate with an annual independent Inspector General assessment against NIST SP 800-53, or an equivalent national scheme.